In a craft brewery's control app, Claude opens valves and starts pumps through the Claude API, and the brewer wants those actions to happen singly. The developer's code watches for a response containing several calls and only then switches on the one-at-a-time option for the next request. By that point the batch of calls already exists, so the option looks broken.

The setting is `disable_parallel_tool_use`, and when it seems ignored, the likely cause is that it was set too late in the conversation. It has to be present on the request that returns `tool_use`, meaning the request whose response contains Claude's tool calls. Turning it on afterward has no effect on calls that were made earlier. Move the setting up to the request that asks Claude to operate the valves instead of adding it in reaction to the response.